On the Claude Platform, Claude Haiku 4.5 and Claude Haiku 5.5 differ in their minimum cacheable prompt length, the size a prompt must reach before prompt caching can apply. The threshold is 4,096 tokens for Claude Haiku 4.5 and 512 tokens for Claude Haiku 5.5. The higher limit showed up in Anthropic's October 2026 test of 79 scripted tasks run as Claude Managed Agents sessions: 80% of Claude Haiku 4.5's requests were not cached, and every one of those had a prompt of about 4,100 tokens or fewer.